"We need six more months," says the platform lead at a logistics company, whose Model Context Protocol (MCP) integrations depend on a feature scheduled for retirement. She has drafted a chat message asking a maintainer to push the date back informally.

An informal agreement cannot move the date. SEP-2596, MCP's Specification Feature Lifecycle and Deprecation Policy (created 2026-04-17), lets the Core Maintainers carry out a removal without a new SEP, but every other change to a deprecation or removal requires one. A SEP is the proposal that MCP specification changes go through. The policy's examples are extending the timeline, shortening the timeline, and restoring the feature to the Active state.

Her route is an extension SEP. Any contributor may propose one, a Maintainer or Core Maintainer sponsors it, and the Core Maintainers approve it under the governance decision process.